Two freelancers share an office. Luis keeps making the same three small fixes whenever Claude adds a feature to his client's site. Hana is starting from an empty repository and hasn't settled how her project should behave. Both wonder where to begin.

Delba de Oliveira's July 22, 2026 article on verification loops in Claude Code has advice for each. A verification loop is an iterative process in which Claude checks and attempts to fix the work. On an existing project, making the same small corrections every time Claude implements a new feature means it is time to write a custom loop. Luis's first step is to write down everything he finds himself doing every time.

For a new project, the article says to write the best-practices version in plain English, "the way you'd hand it to a new teammate on day one." That is Hana's starting point.